Finding out which store changes bring more sales and profit calls for testing them once they are planned. For a shop running on WooCommerce, the changes might be cart recovery, email campaigns, signup forms or popups. Planning those four and then running the tests is a stated use of the Claude marketplace plugin called WooCommerce Sales & CRO - Automations.app.